**The audit draft doesn't read like our team's reports. Can I fix that, and speed up my review?**

*I ran a competitor heuristic audit in Claude Cowork. The format is off, and I can't tell which findings deserve a second look.*

There's a simple fix for each. For the format, drop an example you like into the working folder that Claude reads from. Claude then matches its structure and voice.

For the review, add this line to your prompt:

```
flag anything you're not confident about
```

Claude marks the points it is unsure of, which tells you where to look first when you go through the draft.